**Decision guide: a join fails in the Zoom Video SDK for Web**

When `client.join()` fails in a Zoom Video SDK for Web app, the error text points to the remedy. The video-sdk/web skill of the Zoom plugin in Anthropic's knowledge-work-plugins repository names three common join errors.

- **`Invalid signature`**: The signature is a JWT generated on the server, and this error means that it is expired or malformed. Generate a new signature.
- **`Session does not exist`**: The host hasn't started the session yet. Show a "waiting" message and retry.
- **`Permission denied`**: The user denied camera or microphone access. Request permission again.

The skill's example handler catches the failure and branches on a substring of `error.reason`:

```javascript
try {
  await client.join(topic, signature, userName, password);
} catch (error) {
  if (error.reason?.includes('signature')) {
    // Regenerate signature and retry
  } else if (error.reason?.includes('Session')) {
    // Show "Waiting for host..." and poll
  } else if (error.reason?.includes('Permission')) {
    // Guide user to enable permissions
  }
  console.error('Join failed:', error);
}
```

If the join succeeds but a feature is missing, compare the browser with the skill's compatibility figures. Video and audio are supported on Chrome 80+, Firefox 75+, Safari 14+ and Edge 80+. Screen share has the same minimums except on Safari, where it needs version 15+, and the skill's Safari notes add that screen sharing requires macOS 15+. Virtual background works on Chrome 80+, Firefox 90+ and Edge 80+, and Safari does not support it.